Review Safety Cases is the procedure a platform's team follows for an Enterprise Frontier Safeguards (EFS) customer whose bucket the platform holds. It doesn't extend to customers who hold their own bucket. Those customers review their own Safety Cases, and the platform can't respond to them, so a platform with both arrangements reviews cases only for the buckets in its own hands.